**Decision guide: which Claude tool Mid-Ohio Food Collective uses for which job**

Mid-Ohio Food Collective is a food bank that develops FreshTrak, a platform for pantries and food banks. Anthropic's case study shows its staff matching different Claude tools to different tasks.

**When a code change should become a pull request, the team uses Claude Tag.** Staff brief it in Slack, and it works through the codebase. A technical support team member with no engineering role was set up on it and guided through her first task by phone. Her pull request was in Slack when Mark Mollenkopf, Director of Software Engineering, reached home, and it entered production a day later. His comment was, "She's not an engineer. She is now."

**When something unusual breaks, support staff use Claude chat.** They have Claude search the FreshTrak codebase for the likely cause. The case study says this leads them to the origin of a problem faster.

**When options need to be talked through, the choice is voice mode.** Mollenkopf called two-way voice conversation one of the "game-changing" uses of Claude for him and his team. He works through infrastructure, architecture and pipeline options this way, and business analysts use it to turn field observations into prototypes.

**When leadership must stay current, the Claude API does recurring research.** One developer built an environment that scans news and publications for anything that could affect food banking. It watches crop losses and overproduction, economic conditions such as fuel and utility prices, regulatory changes in Ohio or other states, and environmental and technology changes.

**For checking pantry hours, the plan was the Claude Developer Platform.** Under "agentic verification," Claude would confirm hours directly with agencies so that no family is sent to a closed door. This was a next step and had not shipped.